**Q: Tone seems like a soft thing to choose an AI model on. What did ClassDojo mean when it said Claude's tone mattered for teachers?**

Brendan Kereiakes, ClassDojo's Product Lead for Core, Growth & Teacher AI, explained in Anthropic's ClassDojo case study that many AI models struggle with humor, emotion and conversation. In ClassDojo's experience, he said, Claude "consistently produced responses that felt warm, thoughtful, and aligned with the way teachers and families naturally communicate." His practical reason for caring about this was that teachers aren't professional prompt engineers, so they need tools that work intuitively. Tone was one of three factors, alongside accuracy and safety, on which ClassDojo selected Claude after evaluating several models.